Technical issue, integration and API, and training and education are three of the sample intent categories for classifying support tickets with Claude, where intent means what the customer wants. Under technical issue come hardware problem, software bug, compatibility issue and performance problem. Integration and API groups integration assistance, API usage questions and third-party compatibility inquiries. Training and education collects product training requests, documentation inquiries, and webinar or workshop information.